**Role restriction events for Claude Mobile apps**

`org_role_permission_added` and `org_role_permission_removed` are the audit log events that record changes to a custom role's Claude Mobile app restriction on Enterprise plans. The Compliance API equivalents are `rbac_role_permission_added` and `rbac_role_permission_removed`. In both places, the `action` field shows the restriction. Block unmanaged apps appears as `taint_public_mobile_apps_blocked`, and Block all mobile apps appears as both that value and `taint_managed_mobile_apps_blocked`.